**Long editing session in Word. Should I start a new Claude chat every so often so it doesn't run out of room?**

The add-in manages that for you. Claude for Word uses auto-compaction, which means that longer conversations are automatically compacted into new conversations to avoid running out of context. As a result, a single conversation can span an entire workflow, for example from asking about a contract's terms through editing clauses and working through comments.

Usage limits are a separate matter. Your use of Claude for Word is associated with your existing Claude account and is subject to the same usage limits. The add-in is available on Pro, Max, Team, and Enterprise plans.